Every time a new Claude model appears, someone on a solar-installer platform's team edits a hard-coded allowlist. The list decides whether the assistant may run roof-shading simulations in the background while Claude answers the installer's other questions. The list is usually out of date.

The background behavior comes from async tools on the Messages API, supported by Claude Opus 4.8 and newer models such as `claude-sonnet-5-6`. On the Claude API, code can look up support directly. The Models API gives each model a `capabilities.async_tools.supported` value, and the application reads it before sending a request. This suits a model released after the documented list of supported models.

When the value shows support, the application declares the wait tool and answers slow calls with `status: "running"`. Otherwise it sends ordinary results, because on an older model the wait tool, a running result, or a late result returns a 400 error.